Once a credential exists in a Claude Tag Bundle, editing it and removing it go to the same address and differ in HTTP method. Removal reports the credential's ID as `bundle_credential_id` and uses `DELETE`. Editing returns the credential as it now stands and uses `POST`. The shared address in the Claude Tag API (beta, available to Claude Enterprise organizations only) is `https://api.anthropic.com/v1/organizations/claude_tag/bundles/{bundle_id}/credentials/{credential_id}`.